`has_more`, `first_id` and `last_id` are the pagination fields in a Get chat messages response from the Claude Compliance API (Claude Enterprise only). They are useful for very long chats, which you can page through with `limit`, `after_id` or `before_id`. Paging is optional: omit `limit` and the full message set arrives in one response, as with this call:

```bash
curl --fail-with-body -sS \
  "https://api.anthropic.com/v1/compliance/apps/chats/claude_chat_01H5CWunD7RpVJ5bHa8RCkja/messages" \
  -H "x-api-key: $ANTHROPIC_COMPLIANCE_ACCESS_KEY" \
  -H "anthropic-version: 2026-10-21"
```